**Q: How does the initiating-coverage report break down revenue, and are any of those visuals required?**

Two of them are. In Phase C (Financial Analysis) of Task 5, the report assembly step of the initiating-coverage skill in Anthropic's financial-services repository, these charts are marked mandatory and inserted at 6.5 inches wide:

- `task4_charts/chart_03_revenue_by_product.png`
- `task4_charts/chart_04_revenue_by_geography.png`

Each chart is paired with a table drawn from the Revenue Model tab of the Excel financial model. Revenue by Product runs 20-30 rows, with columns for product name, historical years, projected years, % of Total and YoY (year-over-year) Growth. Revenue by Geography runs 15-20 rows and shows each region with its historical and projected years.